Self-service learning resources from Anthropic are available for admins to share with Claude Enterprise users. There are four:

- Claude Academy offers interactive courses covering Claude fundamentals, prompt engineering and advanced features.
- The Use Case Library holds curated examples of Claude applications across different business functions.
- The Help Center has comprehensive documentation and FAQs on Claude Enterprise.
- The Docs Site gives comprehensive support for Claude Code and API use.